**Troubleshooting: an MCP tunnel host can't reconnect after token rotation**

*Applies to:* MCP tunnels on Claude Platform (research preview), deployed with Docker Compose without programmatic access.

*Symptom:* Someone clicked **Rotate token** on the tunnel detail page in the Claude Console. Later, one host rebooted or its cloudflared container crashed, and that host can't reconnect to the tunnel.

*Cause:* The **Rotate token** button invalidates the current tunnel token at the moment of the click. From then until a host has the new value in `TUNNEL_TOKEN` and cloudflared has been restarted with it, any cloudflared restart on that host leaves it unable to reconnect.

*Fix:* On the affected host, change into the `mcp-tunnel/` directory, export the new token from the Console, and restart cloudflared:

```bash
export TUNNEL_TOKEN='eyJ...'
docker compose up -d cloudflared
```

Do the export in the shell that runs the compose command. The compose file has no default for `TUNNEL_TOKEN` and reads it from the host environment, so a fresh shell or a rebooted machine needs the export repeated.

*Confirm:* Call an upstream MCP server from Anthropic's side, which tests the whole path. For the sample MCP server on the `echo` route, use `https://echo.<your-tunnel-domain>/mcp`.

*Prevention:* Treat manual rotation as three linked actions: click **Rotate token**, update `TUNNEL_TOKEN` on each host, and restart cloudflared on each host. Work through all hosts promptly after the click, so that the window in which a crash or reboot strands a host stays short.